**One project, four output formats, four Skills**

Consider a quarterly report that needs a spreadsheet, a written document, slides and a PDF. In the Claude API, each piece maps to one of Anthropic's four pre-built Agent Skills, which give Claude specialized expertise. Building or analyzing the spreadsheet belongs to the Excel Skill, `xlsx`. Drafting or editing the written document calls for the Word Skill, `docx`. Slides, whether new or being revised, go to the PowerPoint Skill, `pptx`. Generating the PDF is the job of the PDF Skill, `pdf`.